**Strict tool use and structured outputs constrain different things**

Strict tool use applies to tool inputs: with `strict: true` on a tool definition, the arguments that Claude sends match that tool's schema. Structured outputs applies to the response itself and gives it a fixed JSON shape. Either can take the place of forced tool use in the Claude Messages API, which matters on models such as Claude Opus 5.6 and Claude Sonnet 5.6 that reject forcing with a 400 error. Whichever one is chosen, `tool_choice` remains `auto`.